**Q: A vendor gave us access to their hosted MCP server. Which Claude API feature do I use to hook it up?**

Use the MCP connector. That is the Claude API feature for working with third-party remote MCP servers, meaning servers that another company has deployed to offer its services and tools over the MCP protocol. Your vendor's hosted server fits that description. You will want two references open: Anthropic's MCP connector documentation, which explains how remote MCP servers are used with the Claude API, and the vendor's own documentation, which gives the connection instructions particular to that server. Have any authentication credentials that the server requires ready before you begin.